**I'm writing an admin script for our organization's Plugins and would like to store each share's ID, then edit the share later over the API. Can that be done?**

Neither step works with the Claude Platform's beta organization Plugins API. A share, represented by a `BetaPluginShare` object, is a grant that the owner of a member-owned Plugin has given, and it has no ID of its own, which leaves your script no share ID to store. Shares are also read-only in this API, so the script cannot change them through it. What it can do is read them: `GET /v1/organizations/plugins/{plugin_id}/shares` lists the shares for a given Plugin, using the Plugin's ID in the path.